If an application runs Claude Haiku 4.5, Sonnet 4.6, Opus 4.5, Opus 4.6, or Opus 4.7 and needs the model to click, type, and take screenshots on a desktop, support comes with beta status. All five models have it through the Messages API on Claude Platform on AWS, Amazon Bedrock (bedrock-runtime), Microsoft Foundry hosted on Anthropic, Claude Models on Google Cloud in both its Anthropic managed and Google managed forms, and the Claude API. The capability in question is the computer use tool.